A marketing coordinator at a small furniture shop was handed a list of add-ons that a colleague wanted the team to try with Claude. One name on the list was new to her, and before passing it along she wanted to know two things: whether it appeared in Claude's own marketplace, and whether Anthropic had put any mark on it.

The add-on was Bria AI. It is a plugin, and it has a listing in the Claude marketplace on claude.com, at https://claude.com/marketplace/plugins/bria-ai. On that page the plugin carries the label "Anthropic verified". The listing also has a "Plugin source" entry with a "View source" link.

She answered both questions by opening that address. In her note to the colleague she wrote that Bria AI is listed in the Claude marketplace as a plugin and is marked "Anthropic verified", and she included the address.